Append-only history means adding new turns to a conversation without editing earlier ones. On Claude Mythos 5.2 it avoids the edits that fail the prefix check, which returns a 400 error, and it keeps the prompt cache warm. If your code builds the `messages` array itself, run the test for edited earlier turns against `claude-mythos-5-2` and fix every `prefix_binding_mismatch` entry it turns up.